# Worked example: staging, assigning and linking a HubSpot ticket

Suppose an existing HubSpot ticket needs a new pipeline stage, an owner and a link to a contact. The calls below follow the API reference of the hubspot plugin in anthropics/claude-tag-plugins.

First comes the stage. `GET /crm/v3/pipelines/tickets` returns all ticket pipelines with their stages; `{type}` in this path is `deals` or `tickets`. Had no suitable pipeline existed, `POST /crm/v3/pipelines/{type}` with `{label, displayOrder, stages}` would create one. Each stage object carries `id`, `label`, `displayOrder` and `metadata`, which for tickets is `{ticketState}`, either `OPEN` or `CLOSED`, and for deals is `{probability}`. The stage `id`, not the `label`, goes into `hs_pipeline_stage`.

Next is the owner. `GET /crm/v3/owners` lists users who can own records and accepts `email`, `limit`, `after` and `archived`. The owner's `id`, not the `userId`, belongs in `hubspot_owner_id`. Both values are written with `PATCH /crm/v3/objects/tickets/{id}`:

```json
{"properties": {"hs_pipeline_stage": "<stage id>", "hubspot_owner_id": "<owner id>"}}
```

The last step is the link. The built-in type ID for ticket → contact is 16, while the reverse, contact → ticket, is 15. The idempotent v4 call is:

```
PUT /crm/v4/objects/tickets/{fromId}/associations/contacts/{toId}
[{"associationCategory": "HUBSPOT_DEFINED", "associationTypeId": 16}]
```

Linking the ticket to a company would use 339, or 26 for the primary company, and linking it to a deal would use 28. From the other side, company → ticket is 340 (primary 25) and deal → ticket is 27. When in doubt, confirm any of these from `GET /crm/v4/associations/{from}/{to}/labels`. To check the result, `GET /crm/v4/objects/tickets/{id}/associations/contacts` lists the associated IDs and types.